An admin trying to control Claude Enterprise consumption can match each question to a part of a smart report. For spend with no return, such as rework loops or sessions that yield nothing usable, read Most common frictions and Inefficiencies; enabling a connector or setting is often the answer. For repeated work worth turning into a shared skill, read Recommendations, then follow the skill's cost and ROI in the Skills view after rollout. Whether costly work matches its value is a question for Cost per session by type of output, and concentrated spend appears under Most expensive sessions.